A film-subtitling startup reaches Claude through its cloud provider's account. Its Rust developer has started hand-writing an HTTP wrapper for that provider, assuming the official library can't help.

The Anthropic Rust SDK (beta) has a client for each cloud platform. Five Cargo features, which are optional build switches, add them: `bedrock` for Amazon Bedrock, `aws` for Claude Platform on AWS, `vertex` for Claude Models on Google Cloud (Google managed), `google-cloud` for Claude Models on Google Cloud (Anthropic managed), and `foundry` for Microsoft Foundry. Setup has two steps: turn on the feature, then import the platform's module from `anthropic::platforms`. The startup uses the Google managed offering:

```bash
cargo add anthropic --features vertex
```

```rust
use anthropic::platforms::vertex;

#[tokio::main]
async fn main() -> anthropic::Result<()> {
    let client = vertex::ClientBuilder::from_env()
        .region("global")
        .project("my-project")
        .build()?;
    Ok(())
}
```